`respjson.Field` is the type that the Anthropic Go SDK uses to describe one property of a Claude API response. Each response struct has a special field named `JSON`, and inside it sits a `respjson.Field` for every property. The data lives in the struct's regular fields, which are all ordinary value types such as `string` and `int`, never pointers or wrappers. In this illustrative struct, `Owners` is the number and `JSON.Owners` is its metadata:

```go
type Animal struct {
	Name   string `json:"name" api:"nullable"`
	Owners int    `json:"owners"`
	Age    int    `json:"age"`
	JSON   struct {
		Name        respjson.Field
		Owners      respjson.Field
		Age         respjson.Field
		ExtraFields map[string]respjson.Field
	} `json:"-"`
}
```